Seeing who gained and who lost access to a shared Smart Report, an aggregate analysis of an organization's Claude usage, takes one activity from the Compliance API feed at `GET /v1/compliance/activities`. On `claude_insights_report_sharing_updated`, members newly granted access by that change appear in `added_account_ids`, while members cut off by it appear in `removed_account_ids`. Either array is optional.

```json
{
  "type": "claude_insights_report_sharing_updated",
  "added_account_ids": ["user_01HX..."]
}
```